**Getting strategic guidance in the middle of a turn**

Planning, getting unstuck and reviewing work before finishing are cases where the primary thread of a Claude Managed Agents session can ask another model for guidance. Each request runs as a brief `anthropic.advisor` thread, charged at the consulted model's rates, and the turn survives if it fails. Naming a model less capable than the agent's own produces a 400. Roster agents have no way to consult this model, and the coordinator cannot send it messages. It is the advisor, declared as `{type:"advisor", model}`, limited to one per roster and allowed to stand alone there.